A public HTTPS URL, scale-to-zero and no infrastructure to manage are the three things that Anthropic's claude-cookbooks repository says a developer gets from one of its hosting options for the research agent. No separate image is needed for this option, since it reuses the `hosting/Dockerfile` image shared by all three hosting tiers and launches it with `modal.Sandbox`. The cookbook labels this option Tier 2, the Modal deployment.